Engineers working up transmission poles, inside engine rooms or at field sites are the intended users of an AI assistant that IFS Nexus Black built on Anthropic's Claude. The assistant is called Resolve. It serves as the company's flagship product and, according to Anthropic's customer story, was the first major product of the collaboration between IFS Nexus Black and Anthropic.